Devraj supports a genomics lab whose data files are enormous. His Model Context Protocol (MCP) server currently has users split files by hand before submitting them, and he wonders whether the coming standard for user-supplied files will consider sending data in pieces or through a temporary upload link.

The MCP File Uploads Working Group may evaluate exactly these approaches: streaming, chunked transfer and presigned upload URLs are all named as options for its design work. None is promised. Whether they land in the initial SEP (the specification proposal, with SEP-2356 listed as Draft) or in a follow-up is a working group decision, and the charter does not constrain it either way. Devraj can raise his lab's case in the group's Discord channel, `#file-uploads-wg`. Changes to the transport layer or session model remain out of scope.